Ingrid maintains an Express.js service for a university's remote-learning office. She is adding a check on incoming Zoom notifications and wonders whether she can parse the JSON, turn it back into a string and hash that.

The `setup-zoom-webhooks` skill of the partner-built Zoom plugin for Claude (anthropics/knowledge-work-plugins) says to capture the raw request body for signature verification and to avoid re-serializing the JSON. Its example saves the raw buffer while Express parses the request:

```javascript
app.use(require('express').json({
  verify: (req, _res, buf) => { req.rawBody = buf; }
}));
```

Inside the handler, it picks the body to sign:

```javascript
const body = req.rawBody ? req.rawBody.toString('utf8') : JSON.stringify(req.body);
```

The string that gets hashed is `req.rawBody.toString('utf8')`, the body as it was received. `JSON.stringify(req.body)` serves only as a fallback when no raw body exists.